**I'm building an internal triage view for Safety Cases. Can I display the prompt straight from the case, and what else is there to show?**

The prompt isn't in the case. Under Enterprise Frontier Safeguards, which is in beta, a Safety Case never contains prompts or responses. It carries identifiers and details such as:

- status
- timestamps
- policy categories
- any enforcement action taken
- references to the related Transcripts

The prompt and response text lives in Transcripts, the readable copies that Anthropic writes for your team. So a triage view can show those details from the Safety Case itself and use the references to find the related Transcripts when a reviewer needs the conversation.